**Are there extra `helm install` flags to know about when reinstalling the self-hosted Claude Managed Agents sandbox chart for `v1beta1`?**

There are two, each with a narrow condition. Add `--server-side=false` if you use Helm 4 and your first install came from the release archive's Kustomize overlay:

```bash
helm install cma kubernetes/chart --namespace cma -f cma-values.yaml --wait --server-side=false
```

Add `--force-conflicts` on a retry when the only conflict reported is on `.spec.replicas`.

After any failed install, fix the cause and repeat the whole reinstall step. That covers deleting the sandbox templates, warm pools, and Helm history Secrets, installing, and restarting the deployments. Don't clean up with `helm uninstall`, because it deletes the sandboxes' network policies.